The handler checklist in the Zoom plugin's Team Chat webhook events reference sets out four items for code that receives Zoom Chatbot API webhooks. Its first item is to verify the request, following Zoom's verification guidance. Its second reads "Parse payload carefully (treat as untrusted input)," where the payload is the data that arrives with the event. The partner-built plugin is published in Anthropic's knowledge-work-plugins GitHub repository.